**Post-incident write-up: the summarizer script that stopped working**

*Context.* A team runs an agent on Claude Managed Agents (beta) in a cloud sandbox with `limited` networking. The environment's `allowed_hosts` list includes `api.anthropic.com`, and one of the agent's scripts sends report text to the Messages API. The key in that script came from the research division, which has its own Claude organization, separate from the one that runs the session.

*Symptom.* The script received HTTP 403 with this message:

```text
Access restricted by network policy. Contact IT Administrator.
```

*What we ruled out.* The key was valid, and the host was allowed. In fact the allowed host is one of two conditions that bring these restrictions into play. The other is that sandbox code calls the Claude API, which our script did.

*Cause.* The Claude API treated the research key as belonging to "another organization." Common ownership makes no difference: a second organization of the same company falls into that category. Keys and access tokens from trusted organizations are exempt, unless the call triggers a Claude Code routine, but research was not one of ours.

*Why earlier runs passed.* Before December 14, 2026, the API accepts this kind of call.

*Rejected fix.* Someone proposed putting a key from the session's own organization into the script. Anthropic warns against that substitution, for access tokens as well as API keys, so we dropped it.

*Chosen fix.* We moved the Messages API call out of the sandbox. Had that been impossible, the next step would have been checking whether we could trust the organization that owns the key.